**Right now my dashboard loops over every Claude Enterprise member to check one person's role. That feels wasteful, since I already store their `user_...` ID. Better option?**

Fetch the member directly. The Admin API endpoint `GET /v1/organizations/users/{user_id}` returns a single Claude Enterprise member by ID, so the loop can go. An Enterprise Admin API key with the `read:members` scope covers it. The Python SDK exposes the endpoint as `retrieve`:

```python
import anthropic

client = anthropic.Anthropic()

user = client.organization.users.retrieve("user_01AbCdEfGhIjKlMnOpQrSt")

print(f"id: {user.id}")
print(f"email: {user.email}")
print(f"role: {user.role}")
```

The client reads the key from the `ANTHROPIC_API_KEY` environment variable, and `user.role` holds the value your dashboard needs.